**Q: Can I keep `speed: "fast"` in my request when I move to Claude Sonnet 5.6?**

Only where fast mode is listed for your platform. On Claude Sonnet 5.6, and equally on Claude Opus 5.6, sending `speed: "fast"` returns a 400 unless Anthropic's Fast Mode page lists it for the platform you are calling. Check that page for your platform before carrying the field over from an existing request.

If your platform isn't listed, remove this field from the request body:

```json
"speed": "fast"
```

A 400 is not a retryable error, so an automatic retry loop that resends the same body will not get past it.